**A shared set of plugins disappeared**

Designers at a small agency report that the company's shared plugin collection is gone. Hannah, who administers their organization, wants to confirm whether someone removed it on purpose before she rebuilds anything.

She can check the activity feed in Anthropic's Compliance API, served at `GET /v1/compliance/activities`. When an admin deletes an organization marketplace, the feed gains a `marketplace_deleted` activity, and its `marketplace_id` field tells her which marketplace was removed.

```
GET /v1/compliance/activities?activity_types[]=marketplace_deleted
```

Hannah matches the `marketplace_id` against the ID of the missing marketplace, then reads `actor` and the optional `created_at` on the same item. The `activity_types[]` filter cannot be used together with `exclude_activity_types[]`, so her request uses only the first. A short page does not mean the end of the results; she continues until `has_more` is `false`.